Hiding projects in Claude Desktop on 3P leaves some activity going. Scheduled tasks inside a project continue to run, including in a project that had been paused, and any task already open in a project carries on. What does stop, on the user's own computer, is messaging the chat that starts a project's tasks. These are the effects of turning off `projectsEnabled`; an administrator who wants every scheduled task halted turns off `scheduledTasksEnabled`.